Callback checking, code exchange and ID token validation each need something saved earlier. Step 2 compares the callback against `state`, Step 3 submits the PKCE code verifier, and Step 4 looks at `nonce`. To have them ready, the server creates a fresh random set whenever the user clicks the button and keeps it with that browser's session. Claude Platform's Sign in with Claude beta expects this generation in Step 1 of every sign-in.